When an agent in a Claude Managed Agents session works toward an outcome (a stated definition of done with a rubric), the scoring of its artifact takes place outside the agent's own context window. Each iteration is checked against the rubric, and the agent receives feedback on the gaps for each individual criterion. That job belongs to a separate grader with its own independent context. Managed Agents is in beta.